While drafting his first Claude Code plugin agent, a game studio's tools programmer has a short summary of when to use it and several longer worked examples. He can't decide whether everything belongs at the top of the file.

The guide "Agent Triggering: Best Practices", part of the agent-development skill in Anthropic's plugin-dev plugin, says an agent file talks about triggering in two places that load at different times. The `description:` field in the YAML frontmatter is loaded into context whenever the agent is registered, and the harness uses it to decide when to dispatch the agent; the guide says to keep it flat prose. A "When to invoke" section in the agent body is loaded only when the agent is actually invoked, and it holds worked scenarios as a bullet list of prose descriptions. His summary goes in `description:`, and his worked examples go in the body section.